**Q: I assumed the GEO/SRA download workflow in Anthropic's bio-research plugin was for processing reads fresh off my own sequencer. Is that what it's for?**

No. The GEO/SRA data acquisition workflow, part of the nextflow-development skill in the bio-research plugin (from Anthropic's knowledge-work-plugins repository), deals with raw sequencing data held in NCBI GEO/SRA. Its stated uses are three: reanalyzing published datasets, validating findings, and comparing results against public cohorts. A typical request would be "Find differentially expressed genes in GSE309891 (drug-treated vs control)", where the starting point is a public GEO study accession. The workflow downloads that study's data and prepares it for an nf-core pipeline.